Staff at a museum consortium draft exhibit labels with an in-house tool that calls the Claude API directly. Its maintainer wants Claude Opus 5.6 under the consortium's existing agreement that Anthropic keeps no prompts or outputs, and she has a named contact at Anthropic.

The agreement is legacy zero data retention (Legacy ZDR), and it doesn't automatically extend to Claude Opus 5.6. An organization with an Anthropic account team, which neither runs a platform offering Claude to its customers nor goes through a cloud provider, asks that team to confirm its eligibility. After the confirmation, it can use Claude Opus 5.6 under Legacy ZDR for its own internal use and for non-promptable offerings without signing additional terms. The label tool is internal use. A promptable offering would first require accepting the Platform Zero Data Retention terms, unless terms already signed cover the model.